A ski-resort concierge app toggles its lift-pass tool between turns on the Claude API, using `claude-opus-5` and the `inline-tools-2026-09-15` beta header. The company now plans to move the app to Amazon Bedrock, and the developer asks whether that header can stay.

It cannot. Mid-conversation tool changes, the beta feature that offers and withdraws tools with `tool_addition` and `tool_removal` blocks, depend on a header whose support varies by platform:

| Platform | Header to send |
| --- | --- |
| Amazon Bedrock; Claude Models on Google Cloud (Google managed) | `mid-conversation-tool-changes-2026-07-01`, the only one supported |
| Claude API; Claude Platform on AWS; Claude Models on Google Cloud (Anthropic managed); Microsoft Foundry | `inline-tools-2026-09-15`, preferred, though both are accepted |

The Bedrock deployment therefore sends `mid-conversation-tool-changes-2026-07-01`. A move to Claude Platform on AWS would have needed no header change.